IG Group's team built a structured exercise to demonstrate Claude's capabilities to company leaders. It walked executives through a complete business analysis workflow, showing how Claude could assist with every step of a strategic project from brainstorming to presentation. Olga Pirog said in Anthropic's case study that executives saw Claude turn a days-long process into one of under two hours and were "completely blown away."